Records of Anthropic personnel viewing your data survive a period when you are unable to read them, but your Claude Platform organization's other activity from that period is never recorded and can't be recovered afterward. Anthropic keeps logging the `anthropic_access` events of Access Transparency throughout, and you regain the ability to read them on re-enabling. This is what happens when you turn off the Compliance API.